Habit led a developer at a sheet-music store to export a personal Claude API key before testing a transposition agent against the company's own cluster.

That is the wrong credential. A self-hosted Claude Managed Agents server on Kubernetes uses a Claude API key for its own model calls, while the `ant` CLI talks to it with the server API key, generated during the install. The server API key sits in the `CMA_SERVER__API_KEY` field of the `cma-server-keys` Secret in the namespace `cma-server`, and `base64 -d` decodes it. With the server's port forwarded to the laptop, run:

```bash
export ANTHROPIC_BASE_URL=http://127.0.0.1:8400
export ANTHROPIC_API_KEY=$(kubectl -n cma-server get secret cma-server-keys -o jsonpath='{.data.CMA_SERVER__API_KEY}' | base64 -d)
```

The variable is still called `ANTHROPIC_API_KEY`, but it now carries the server key. An install whose server values file sets `earlierNames: true` uses other object and command names.